**Progress updates troubleshooting: effort and chain length**

Progress updates (beta, Claude API) that show up less often than expected call for two checks. First, look at the request's effort level, since supported models such as Claude Sonnet 5.6 write fewer of these between-call notes when effort is higher. Second, look at how many tool calls run in sequence, because long chains reduce them as well. Blocks that are present but blank are a separate matter: the default `display` value, `"omitted"`, leaves update blocks empty, and an update block can be empty under any value.